**Q: I assume the earnings-analysis skill in Anthropic's financial-services repo always pulls the 10-Q, posted the same day as the release. Correct?**

Not quite, on either point. The skill's workflow uses the most recent 10-Q, the quarterly report, only for quarters 1-3. For Q4 it directs Claude to the 10-K, the annual report. It also notes that the filing may come 1-5 days after the earnings release, so a same-day filing shouldn't be assumed. To locate the document, Claude searches SEC EDGAR (sec.gov/edgar/searchedgar/companysearch.html) by ticker symbol. The workflow gives this direct link format:

```
https://www.sec.gov/cgi-bin/viewer?accession=[accession-number]
```